**Q: Right now all the Claude Code enthusiasm on my team runs through me. I'm about to be heads-down on a big project and I worry it'll just fizzle. How do I stop that?**

Move the momentum from you into shared habits. The Claude Code champion kit in the Claude Help Center names this behavior "grow the circle": set up a small number of lightweight, recurring habits so that activity continues while your attention is elsewhere. A dedicated channel and a weekly thread are two examples.

Your worry is well founded. Adoption that depends on a single person is fragile, whereas adoption carried by team habits keeps compounding on its own. Keep the number of habits small and each one light. With a weekly show-and-tell thread, for instance, you post the opening prompt and your teammates provide the content.